**`MCPServers` field of `BetaMessageNewParams`**

`MCPServers` lists the MCP servers for a Claude API request that uses the beta MCP connector. In Anthropic's Go SDK it is a slice of `anthropic.BetaRequestMCPServerURLDefinitionParam`, and each element gives a `URL` and a `Name`:

```go
MCPServers: []anthropic.BetaRequestMCPServerURLDefinitionParam{
    {URL: "https://mcp.example.com/mcp", Name: "my-server"},
},
```

The field is used with `client.Beta.Messages.New` and the `AnthropicBetaMCPClient2025_11_20` beta. A `BetaMCPToolsetParam` in `Tools` must repeat the name in its `MCPServerName`.